**I keep jumping between auth, events and deployment while planning a Zoom app. Is there a recommended order for these decisions?**

The Zoom plugin for Claude, in Anthropic's knowledge-work-plugins repository, gives one in the preflight runbook for its `general` skill. The lifecycle order has four steps:

1. Pick the product path (`REST`, `Meeting SDK`, `Video SDK`, `Apps SDK`, `Phone`, `Contact Center`, etc.).
2. Map the auth flow and the required scopes.
3. Define the event model (`webhooks` or `websockets`) and the correlation IDs.
4. Validate the deployment model and the operational monitoring requirements.

Product selection comes first, then authorization, then events, and deployment and monitoring are checked last. The runbook presents this as something to confirm before deep debugging.